**Do I need to shrink screenshots before giving them to Claude Code?**

*I've been manually scaling down every big screenshot because I remember Claude Code failing with API size errors on large images. Is that habit still needed?*

That problem was addressed in mid-2025. Claude Code 1.0.28, released June 24, 2025, began resizing images before uploading them, and the aim of the change was to prevent API size limit errors. The resizing step you have been doing by hand became something Claude Code performed itself ahead of the upload.

If your memory of those failures comes from an older installation, check where you stand:

```
claude --version
```

Version 1.0.28 is the release in which the pre-upload resizing arrived.